**`port` and `ports` in gateway-sent rules**

On NVIDIA OpenShell 0.1.2, a rule sent by the gateway carries both `port` and `ports`. OpenShell's prover reads such a rule as having no unambiguous port and answers `unsupported` for every candidate policy, which would leave every proposal for a person to decide. The `agentpolicy` tool of the openshell-policy reference (anthropics/claude-quickstarts) handles this by emitting one form, and it refuses a rule whose two fields disagree.